The Common Room plugin's manager-report skill passes the user's zone as `time.timeZone` and handles two kinds of window. Calendar periods such as "this week" or "last month" use `start`/`end`, with the zone's offset at each edge and the end exclusive; across a daylight-saving change the two offsets can differ. Rolling periods use `range`, for example `P7D` or `P30D`. The maximum is one year. Because managers think in weeks, the default is the last full week, Monday to Monday, unless the user asks for something else.